Rows multiplied by a join, churned or failed entities left out, a partial period set against a full one, a denominator that changes between periods, averaged averages, misaligned timezones and segments defined by their own outcome are seven ways an analysis can go wrong. Their names are join explosion, survivorship bias, incomplete period comparison, denominator shifting, average of averages, timezone mismatches and selection bias in segmentation. Each is listed, with its problem and its prevention, in the pitfall catalog of `/validate-data`, a skill in Anthropic's knowledge-work-plugins data plugin.